**Dropping a session's spend cap outside Python**

Removing the cap from a budgeted Claude Managed Agents session (beta) means sending a null budget in a session update, a one-way change whose spelling depends on the language. Three SDKs use a plain null literal: TypeScript takes `budget: null`, Ruby takes `budget: nil` and C# takes `Budget = null`. Java passes an empty optional with `.budget(Optional.empty())`, and Rust calls `.budget(Nullable::Null)`. Go needs `Budget: param.NullStruct[anthropic.BetaManagedAgentsBudgetLimitParam]()`. PHP sends the value as an extra body parameter, `requestOptions: ['extraBodyParams' => ['budget' => null]]`. On the CLI, the flag is `--budget null`.